**A teammate turned off our federation rule for one workspace by hand, without touching Terraform. Does Terraform notice, or do I have to fix it manually?**

Terraform notices when that workspace is named by an `anthropic_federation_rule_workspace`, the Anthropic Terraform provider resource that enables a rule in one more workspace. Your next `terraform plan` displays the difference, and the next `terraform apply` turns the rule back on for that workspace.

If the rule has `applies_to_all_workspaces` set to `true`, it is enabled in every workspace anyway, so your teammate's change only edited the rule's `workspace_ids` list. To find out who made the change, use the Compliance API, which records it along with the person responsible.